**Commands and permissions in cross-session messages**

Cross-session messages in Claude Code, the text one session's Claude sends to another's, carry no power to run commands. A command written in the message, such as `/compact`, arrives as plain text, and Claude Code never executes it. The receiving Claude may still act on what the message says. When it does, Claude Code checks its tool calls against the permission mode and rules of the receiving session.